A nonprofit's systems volunteer looks after two Slack workspaces, one for staff and one for event organizers, and needs to confirm which of them a Bundle is attached to. The Anthropic Terraform provider (`anthropics/anthropic`, in public beta) reports this through the `anthropic_beta_claude_tag_bundle_target` data source, which describes one Bundle attached to one Slack channel or one Slack workspace.

The attribute he wants is `slack_workspace_id`. It is a read-only String that identifies the Slack workspace the Bundle is attached to, and it starts with `slws_`. He supplies the Bundle's `capp_` identifier and the Bundle Target's `btgt_` identifier, then reads the result.

```hcl
data "anthropic_beta_claude_tag_bundle_target" "staff" {
  bundle_id = "capp_..."
  target_id = "btgt_..."
}

output "workspace" {
  value = data.anthropic_beta_claude_tag_bundle_target.staff.slack_workspace_id
}
```